On Monday morning, an operations lead at a publishing house notices output from an agent that she did not expect to run over the weekend. She suspects that someone started it by hand and wants to check. The compliance activity feed of the Claude API has an activity type for exactly that event: `platform_agent_deployment_run_triggered` means that an agent deployment was run on demand on the API platform. She filters the feed to it:

```
GET /v1/compliance/activities?activity_types[]=platform_agent_deployment_run_triggered
```

Each match is a `PlatformAgentDeploymentRunTriggered` object. Its `deployment_id`, such as "depl_01HX...", names the deployment that was run, and its required `actor` field holds a value such as `UserActor` or `APIActor`. The optional `created_at` field, when present, lets her pick out the weekend entries.